How much text did the agent actually write? A product analyst comparing models on tau2-bench, Sierra's evaluation harness, needs that number for a chart, but each conversation also contains turns from a simulated customer that she does not want counted.

Anthropic's eval-audit-and-sweep skill, from the "Picking the Right Model" workshop, gives the recipe. Inside each simulation of `results.json` is a `messages` list. The output-token total is the sum of `messages[*].usage.completion_tokens`, taken only over messages where `role == "assistant"`. The skill's check script expresses it this way, with `s` as one simulation:

```python
out=sum((m.get('usage') or {}).get('completion_tokens',0) for m in s['messages'] if m.get('role')=='assistant')
```

The role filter keeps the total to assistant messages, and `(m.get('usage') or {})` lets a message with no usage data contribute zero.